The developer of a museum audio-guide app needs to lower the prototype workspace's cap today, but the only key on the laptop is a workspace key, which doesn't work with Claude's Rate Limits API. No code is needed for this change, because workspace rate limits can also be set in the Claude Console.

On the Rate limits page (`platform.claude.com/spending/rate-limits`), the developer selects the prototype workspace from the **Workspace** dropdown menu and clicks **Edit** next to the model to be limited. The page shows the same limit information that the API returns. The lower of the workspace's value and the organization-level limit applies. If the museum later wants its provisioning automation to manage these values, the Rate Limits API sets and clears them with Admin API credentials, except on Claude Platform on AWS.